Before a furniture manufacturer installs new software, its network engineer, Kenji, needs the list of hosts that the software will call so that he can open the outbound firewall. He has been guessing at AWS domain names.

Claude Desktop on 3P (third-party inference) supplies the answer. With the Bedrock Mantle provider, which uses Amazon Bedrock's Anthropic-native API surface, the app connects to:

```
bedrock-mantle.<region>.api.aws
```

Here `<region>` stands for the AWS region, such as `us-east-1`. If an administrator has set `inferenceBedrockBaseUrl`, the app reaches the host in that value instead. The host is included automatically in the **Egress** section of the in-app configuration window, which opens from **Developer > Configure Third-Party Inference…**, so Kenji can read it there. He should also note that the `.api.aws` zone has no FIPS endpoint variant.